**`system_prompt` in the Python Agent SDK**

`system_prompt` configures the system prompt in `ClaudeAgentOptions` of the Claude Agent SDK for Python. It defaults to `None` and accepts four forms:

- A string, for a custom prompt.
- `{"type": "preset", "preset": "claude_code"}`, for Claude Code's system prompt, with an optional `"append"`.
- `{"type": "custom", "prompt": "..."}`, for a custom prompt that can also set `"snapshot"`.
- `{"type": "file", "path": "..."}`, to load a large prompt from disk.

```python
from claude_agent_sdk import ClaudeAgentOptions

options = ClaudeAgentOptions(system_prompt="You are an expert Python developer")
```